A failed command, a missing piece of information, and a session that has grown long share one trait: none is grounds for an unattended agent to quit. The agent should retry, gather the information itself, and continue until the task is complete or needs input only the user can give. If its closing paragraph is a plan, analysis, question, next-step list, or promise of undone work, tool calls should follow. Claude Fable 5.1 receives this check on the Claude API from the autonomy block, system prompt text beginning "You are operating autonomously."